A developer who has built several Slack bots sees a handler that waits minutes for an agent to finish. Her habit says to return at once and run the work in the background.

In the Chat SDK × Claude Managed Agents quickstart (anthropics/claude-quickstarts), that change would lose the reply. `src/bot.ts` awaits the turn instead of firing and forgetting because the Chat SDK web adapter keeps its response stream open only until the handler returns. On web, returning early closes the only channel the reply can travel on.

Her habit fits other surfaces. The Chat SDK Slack and WhatsApp adapters need the opposite pattern: acknowledge the platform webhook within seconds, then post the answer through the platform's API later. Whether the handler waits depends on which adapter is in use.